A brand protection manager at a cosmetics firm wants to see, point by point, why a rival's name might or might not be mistaken for a proposed one. The memo from `/ip-legal:clearance`, in the ip-legal plugin of Anthropic's claude-for-legal repository, includes a confusion-factors table for this. Each factor gets a one-line flag noting what cuts each way, plus a direction: weighs toward conflict, against conflict, or mixed. The template lists eight factors: similarity of marks (sight, sound, meaning, commercial impression), similarity of goods or services, channels of trade, consumer sophistication, strength of the prior mark, intent, actual confusion, and likelihood of expansion, also called bridge-the-gap. Where nothing shows actual confusion, the flag can read "no evidence surfaced". The entries are flags for attorney review rather than verdicts.